**Wait, nudge, or read the results directly**

Three responses are available once a Claude Managed Agents (beta) agent abandons an error in a session with dynamic workflow runs. Waiting for the next idle is right if the session resumes `running` by itself, which signals a turn on a run's ending notice. Otherwise the turn failed, and the client reads results from each `workflow_run.status_ended` or prompts the agent onward, as in this Python SDK call. All three apply after a `retries_exhausted` idle.

```python
client.beta.sessions.events.send(
    session.id,
    events=[{"type": "user.message", "content": [{"type": "text", "text": "Please continue."}]}],
)
```